Ravi wrote a check that inspects the structured result a Claude Code subagent hands back and rejects it when fields are missing. He built it on version 2.1.353 as a hook that fires when the subagent stops. One release later, the check no longer saw or blocked anything.

Claude Code 2.1.354 (December 21, 2026) reverted the ability he relied on. Version 2.1.353 had let `SubagentStop` hooks block structured output and read it in `last_assistant_message`, and 2.1.354 took both back.

The replacement is a `PreToolUse` hook on `StructuredOutput`. Ravi moves his validation out of the `SubagentStop` hook and registers it for the `PreToolUse` event, targeting `StructuredOutput`. Any part of his script that pulled the structured result from `last_assistant_message` has to be rewritten, because that field stopped carrying it for `SubagentStop` hooks.